Two extra lines clutter the loop in a school timetable planner: a `finished` boolean set inside the switch and an `if finished { break }` beneath it. The developer added them after finding that a bare `break` in Go leaves only the switch, so the program went on reading the Claude Managed Agents stream.

The streaming pattern for the Anthropic Go SDK uses a label instead. Write `events:` directly before `for stream.Next()`, then `break events` in the cases that end the run. There are two: a terminated event, and an idle event whose stop reason is anything but `requires_action` (which means the session is waiting on your code).

```go
// stream comes from client.Beta.Sessions.Events.StreamEvents
events:
for stream.Next() {
    current := stream.Current()
    switch event := current.AsAny().(type) {
    case anthropic.BetaManagedAgentsSessionStatusIdleEvent:
        if event.StopReason.Type != "requires_action" {
            break events
        }
    case anthropic.BetaManagedAgentsSessionStatusTerminatedEvent:
        break events
    }
}
```